**Q: What does the wage-hour-qa skill in Anthropic's employment-legal plugin do when an exemption question could go either way?**

Step 3 of the skill, called "The flag," tells Claude to be honest about whether the question is a close call. For a borderline duties test, its sample wording is: "The duties test is borderline — this role could go either way. Recommend classifying as non-exempt to be safe, or getting a formal opinion."

The same step covers three other situations. If the answer is clear on the researched rule, Claude should say so. If the law is in flux, for example a recent amendment whose effective date needs confirming, it should say that. If it could not verify that the rule is current, it should say so and not guess.